**Troubleshooting: claiming a prize in the Claude 4 Invite Contest**

The Claude 4 Invite Contest was a referral drawing for Free, Pro and Max users that awarded four months of the Max plan for the Claude apps. These were the points at which a winner could be caught off guard.

**No word arrived while the contest was running.** Notifications went out by email after the contest period ended, so silence during the daily drawings said nothing about the result. The email contained instructions for claiming the reward.

**The email arrived and was set aside.** Winners had 72 hours to reply with the requested information, which left little room for an unchecked inbox.

**The free months could not be applied for an iPhone or iPad subscriber.** iOS users had to cancel their App Store subscription first. Anthropic could apply the free month credits once that cancellation was done.

**A Max subscriber saw no discount in the current month.** For people already on Max, the prize took the form of a $100 off coupon lasting four months, and it began in the month after the current one.

**A Max 20x winner was still charged.** The coupon covered Max 5x completely, giving those users four free months. On Max 20x, it took $100 off and left $100 per month to pay for anyone who wanted to remain at the 20x usage level.

**Max access ended after four months.** The prize was temporary. When the four months expired, each winner was put back on the subscription or plan held before winning, so a former Free user returned to Free.